**From client to output: the C# skeleton**

*.NET dev, first day with Claude. My tool object `calculateSumTool` exists. What are the remaining steps to ask a question and see the replies?*

Three steps remain with the C# SDK's beta tool runner, the helper that runs your tools when Claude calls them. Construct the client with `new AnthropicClient()`. Call `client.Beta.Messages.ToolRunner`, giving it a `MessageCreateParams` followed by your list of `BetaRunnableTool` objects. Then consume the runner with `await foreach`. Your question goes in as a `BetaUserMessageParam` with its `Content` set.

```csharp
var client = new AnthropicClient();

var runner = client.Beta.Messages.ToolRunner(
    new MessageCreateParams
    {
        Model = Model.ClaudeOpus5_6,
        MaxTokens = 1024,
        Messages = [new BetaUserMessageParam { Content = "What's 15 + 27?" }],
    },
    [calculateSumTool]
);

await foreach (var message in runner)
{
    Console.WriteLine(message);
}
```

`MessageCreateParams` here is the version in `Anthropic.Models.Beta.Messages`.